**Q: My Zoom bot runs in a Docker container with no speakers or mic, so surely I can skip installing a sound server?**

You can't if the bot needs raw audio. The Zoom plugin's `meeting-sdk/linux` skill flags PulseAudio as critical and calls it "The #1 issue for raw audio in Docker". It states that raw audio in the Zoom Meeting SDK for Linux requires PulseAudio and a config file, even in headless environments. The fix begins by installing two packages and writing `~/.config/zoomus.conf`:

```bash
apt-get install -y pulseaudio pulseaudio-utils

mkdir -p ~/.config
cat > ~/.config/zoomus.conf << EOF
[General]
system.audio.type=default
EOF
```

The file holds a `[General]` section with the single setting `system.audio.type=default`. After that, the skill starts PulseAudio and loads virtual audio devices.